**Q: Say my failures do bunch up. How does the root-cause-capa skill in Claude for Manufacturing read what each kind of grouping suggests?**

Its clustering check pairs five groupings with what each would point at. Failures grouped by material lot point at the supplier, and this is the signal that routes into what the skill calls Chain 5. Grouping by shift points at training, staffing, a handover, or an environmental swing overnight. Grouping by operator points at training or a work-instruction gap, and the skill says to handle it with care. Grouping by machine or cell points at equipment condition, tooling or a setup. Grouping by position relative to a tool change points at tool wear, which usually also shows as a trend rather than a cluster. Each comparison is to be computed, not eyeballed from a table.